**Specification: what the eval harness must record in a Claude cost search**

This specification covers the harness for an eval-driven search that lowers the cost of an app built on the Claude API. An arm is one configuration being compared.

**Serving identity.** For each arm, store the model id returned in the API response. The id in the config is not an acceptable substitute.

**Usage data.** Every case must carry its usage fields, and the harness confirms their presence case by case. An eval surface that does not report usage is unsuitable. Arms without these receipts are not treated as evidence.

**Scoring.** Auto-retry scoring that passes a case when either attempt succeeds is switched off.

**Transcripts.** Keep the transcripts of the baseline repeats, the runs of the unchanged configuration that establish how large a delta must be to be believed. Output-token share and turns per task are read from them as the round-0 diagnostic for the model×effort walk, the comparison of models across effort levels.

**Pricing basis.** One basis is locked before the search begins and stated with the results. It names the price sheet, says whether costs are cache-adjusted, and says whether promo or standard prices apply. Because cache reads cost much less than fresh input, with the exact price depending on the model, a run with a high cache rate can show costs that differ severalfold between accountings.

**Rebuild control.** Where the tuned artifact is generated stochastically, as a built index or wiki is, the harness supports rebuilding it with no change. That control measures build variance, and no edit is judged until it has run. This requirement concerns generated artifacts, not fixed prompts.